**Postmortem: inflated token totals and a broken tool call in a Claude streaming proxy**

*Background.* The proxy relays Claude Messages API server-sent events and rebuilds each final `Message` itself. A release enabled Resumable Messages, a beta feature, and added the `thinking-binding-controls-2026-08-01` beta header.

*Defect 1: token totals ran high.* The proxy added up `usage` across `message_delta` events. Those token counts are cumulative, so each one already includes what came before it. The fix overwrites the stored counts with the latest values.

*Defect 2: a JSON parse failure.* The proxy treated every closed block as finished. A block normally runs from `content_block_start` through any number of `content_block_delta` events to `content_block_stop`, and its `index` gives its position in the final `content` array. With Resumable Messages enabled, however, the stop event can carry `incomplete: true`, and such a block does not belong to the final `content`. The proxy tried to parse that block's tool input and failed. It now drops the block without parsing its tool input, and for a thinking block it no longer waits for a signature.

*Defect 3: stale `input_transformations`.* Under the `thinking-binding-controls-2026-08-01` header, the `Message` object inside `message_start` includes an `input_transformations` array, and the proxy logged only that copy. When a server-side fallback happens mid-stream, the array comes a second time, in the final `message_delta` event, holding the entries of the serving model. The proxy now reads that event as well and logs the serving model's entries.